Working with Vidcast videos from Claude involves five tools. Two are list tools, `vidcast-list-my-videos` and `vidcast-list-shared-with-me`. One is a search tool, `vidcast-search-videos`. The remaining two are get tools, `vidcast-get-video-transcript` and `vidcast-get-video-highlights`. All five are part of the Webex Suite MCP, the integration that the Claude marketplace lists under the title Webex for Claude.